**How do I check whether one particular workload falls inside Access Transparency's scope?**

Run it through four checks. First, the data must be prompt or response content sent through the Claude Messages API or a Claude Code session. Second, the API or feature must be one that zero data retention (ZDR) covers, as marked in the feature eligibility table of Anthropic's data retention guide. Third, the product or platform must be listed as covered in the Surface eligibility table. Fourth, no exclusion may apply. For example, on Claude Platform (the Claude API), data in customer-owned storage gets no record, and neither does a workspace where Access Transparency is off. When the workload passes all four, manual views of its content by Anthropic reviewers generate `anthropic_access` events.